A string beginning with `sk-ant-` is a Claude API key, and it does not need to be written into a program or passed as a command flag. Put it in the environment with `export ANTHROPIC_API_KEY="sk-ant-..."`, and an Anthropic SDK script or an `ant` CLI command launched from that shell finds it without further setup. Because `export` lasts only as long as the current session, a second terminal window needs `ANTHROPIC_API_KEY` set again unless it was configured for every new shell.